The basic architecture of Model Context Protocol (MCP) has two roles. The MCP Client is the developer's server, and it opens connections to MCP Servers. Each MCP Server contains three kinds of things: tools, prompts and resources. A single MCP Client is not limited to one connection; it can link to more than one MCP Server, each of which calls its own outside service.